**What an MCP Interest Group keeps up to date**

An up-to-date charter and an up-to-date member list are what a Model Context Protocol (MCP) Interest Group is expected to maintain in place of formal reports. No quarterly update is owed by this kind of discussion-focused group; that obligation belongs to Working Groups, which are responsible for concrete deliverables. The lighter treatment of Interest Groups is written into SEP-2149, "MCP Group Governance and Charter Template," a process Specification Enhancement Proposal created 2025-01-15 that holds Final status.